**Organizations left out of Claude Enterprise spend grouping by tag**

A HIPAA configuration, customer-managed keys, zero or minimal data retention, or data stored outside the US were among the conditions that kept a Claude Enterprise organization from grouping its project spend by charge code or client-matter number as of November 6, 2026. Anthropic described such organizations as "currently left out." For eligible organizations, the feature had already been turned on by that date as a beta called project tags.